**Capping the bytes billed for a BigQuery query**

To limit how many bytes a BigQuery query job can bill, a caller sets a hard cap in the job's query configuration. A job that would go past the cap fails instead. The bigquery-api skill in claude-tag-plugins describes this setting as a cheap guardrail. It goes inside `configuration.query` on `jobs.insert`, and its name is `maximumBytesBilled`.

```json
{
  "configuration": {
    "query": {
      "query": "SELECT ...",
      "useLegacySql": false,
      "maximumBytesBilled": "1000000000"
    }
  }
}
```